**Comparison: Three Pull Request and CI Items on the Claude Code GitHub Action's Path to 1.0**

Anthropic's roadmap for the beta Claude Code GitHub Action (ROADMAP.md in anthropics/claude-code-action) named eight items under "Path to 1.0". Three of them deal with pull requests (PRs) and continuous integration (CI), the automated checks such as tests and linting that run against a change. They differ in what Claude would read, what it would change, and how the roadmap marks them.

| Roadmap item | What it was meant to let Claude do | Marking |
|---|---|---|
| Ability to see GitHub Action CI results | Look at CI failures and update PRs to fix test failures, lint errors and the like | Struck through |
| Ability to modify workflow files | Update GitHub Actions workflows and other CI configuration files | Not struck through |
| Better code review behavior | Leave inline comments on specific lines and give higher quality reviews with more actionable feedback | Not struck through |

The first two rows both involve CI but have different objects. Seeing CI results concerns the outcome of a run: a test or lint check has failed, and Claude updates the PR to fix the failure. Modifying workflow files concerns the configuration itself, meaning the files that define the workflows.

The third row is about Claude as a reviewer. It combined a mechanical change, comments attached to particular lines, with a goal for the quality and usefulness of the feedback.

Of the eight roadmap entries, only two are struck through. The CI results item is one, and support for triggering @claude from bot users is the other.